On macOS, Homebrew can install rust-analyzer with one command:

```bash
brew install rust-analyzer
```

These instructions appear under the heading "Via Homebrew (macOS)" in the README of rust-analyzer-lsp, the plugin that gives Claude Code a Rust language server for code intelligence and analysis. Anthropic hosts that plugin in the `plugins` folder of its GitHub repository anthropics/claude-plugins-official, where rustup is the method marked as recommended.